An online-auction assistant asks a person to approve a bid before Claude submits it. The reviewer takes a minute to answer, and in that time the listing page updates. The action then runs on a page that differs from the one the approval was based on.

This is a known limitation of the browser toolset, in beta in Anthropic's Python and TypeScript SDKs. An approval rests on the most recent state report, which the driver provides through the `_browser_state` method in Python or `browserState` in TypeScript. Nothing freezes the page after that report, and the SDK doesn't look at the page a second time before running the call. The developer should read a yes from `confirm`, the callable that approves or refuses calls, as a decision about the page as last reported.